**Q: Our Claude Code telemetry goes out over OpenTelemetry. Can I tell 5-minute cache writes from 1-hour ones? And do the spans use standard GenAI attribute names?**

Yes to both, as of Claude Code 2.1.300 (October 14, 2026). That release added two fields to the OpenTelemetry `api_request` event, `cache_creation_5m_tokens` and `cache_creation_1h_tokens`, which split cache writes by lifetime. The same version added attributes from the OpenTelemetry GenAI semantic conventions to trace spans. Examples include:

- `gen_ai.provider.name`
- `gen_ai.conversation.id`
- `gen_ai.tool.name`
- `error.type`

The two additions live in different places. The cache-write fields belong to the `api_request` event, while the GenAI attributes appear on trace spans.